`Anthropic::BedrockMantleClient` is the Ruby SDK class for calling Claude through the Messages API on Amazon Bedrock's `bedrock-mantle` endpoint. It becomes available after `require "anthropic"` and takes its AWS region through the `aws_region` keyword. Calling `client.messages.create` with `model`, `max_tokens` and `messages` sends the request. In this snippet the model is Claude Opus 5.5, under its Bedrock ID.

```ruby
require "anthropic"

client = Anthropic::BedrockMantleClient.new(aws_region: "us-east-1")

message = client.messages.create(
  model: "anthropic.claude-opus-5-5",
  max_tokens: 1024,
  messages: [{role: "user", content: "Hello, Claude"}]
)
```